On call for a fleet of Model Context Protocol (MCP) servers, site reliability engineer Gareth keeps a wiki of house rules for failures, connections, headers and tracing. He would rather point teams at what the protocol project decided.

Five Specification Enhancement Proposals (SEPs), MCP's primary mechanism for major changes, cover this ground. All are Standards Track with status Final, meaning finalized with the reference implementation complete.

On errors, SEP-1303 (created 2025-08-05) treats input validation errors as tool execution errors, and SEP-2164 (2026-01-28) standardizes the resource-not-found error code. On transport, SEP-1699 (2025-10-22) supports SSE polling via server-side disconnect, and SEP-2243 (2026-02-04) covers HTTP header standardization for the Streamable HTTP transport. On tracing, SEP-414 (2025-04-25) documents OpenTelemetry trace context propagation conventions.

Gareth can link each one from the MCP docs site by number, for example `/seps/414`.